**Q: Mocking the Claude Files API for unit tests. What does a realistic upload response look like?**

An upload returns a file object. Here is one for a PDF:

```json
{
  "id": "file_011CNha8iCJcU1wXNR6q4V8w",
  "type": "file",
  "filename": "document.pdf",
  "mime_type": "application/pdf",
  "size_bytes": 1024000,
  "created_at": "2025-01-01T00:00:00Z",
  "downloadable": false,
  "expires_at": null
}
```

Set `type` to `"file"` in your mock. The `id` is the value that Messages requests pass as `file_id`. The object also carries `filename`, `mime_type`, `size_bytes`, `created_at`, and `expires_at`, which is `null` in this example. Keep `downloadable` as `false`, because that is its value for every file you upload. Only files created by skills or the code execution tool can be downloaded.